A brand protection manager has a worry about AI help: generic advice on cease-and-desist letters is useless to him, since his company has its own rules about when to send one. The ip-legal plugin in Anthropic's anthropics/claude-for-legal repository addresses this through its cold-start-interview skill. The skill tells Claude it is meeting the practice for the first time, and that its job is to learn how *they* do IP work, "not how IP is done in the abstract." Claude records what it learns in a living practice profile, which is the plugin's config, stored at `~/.claude/plugins/config/claude-for-legal/ip-legal/CLAUDE.md`. Every other skill in the ip-legal plugin reads that profile before it does anything. He runs `/ip-legal:cold-start-interview` so that the plugin works from his company's enforcement posture, portfolio and approval matrix.